A design studio often invites freelancers into its Slack channels as guests, and it shares a few channels with client companies. Ifeoma, the studio's administrator, wants her setup script to decide per channel how Claude acts when these outsiders are around.

The setting she needs is `guest_policy` in the Claude Tag API, which is in beta and available to organizations on a Claude Enterprise plan. It controls what Claude does while a Slack guest is in the channel, and also in channels shared with another company. It takes an object with one of three types: `{"type": "restrict"}`, `{"type": "channel_only"}`, or `{"type": "allow"}`.

She sends it inside `settings` in a POST to `/v1/organizations/claude_tag/slack_channels/$CHANNEL_ID`, where `CHANNEL_ID` is the channel's `slch_` ID:

```json
{"settings": {"guest_policy": {"type": "restrict"}}}
```

Some setting values aren't available in every channel or organization.